When a month-end close in Anthropic's small-business plugin turns up what looks like a duplicate, Claude's instruction is to display the two records next to each other and delete nothing until it has explicit confirmation. For any flagged item, automatic fixes are ruled out: "Show the gap, recommend the action, wait." Both prohibitions are on the "What not to do" list of the close-month skill.